**A `claude_proj_` ID is in my cost report, but Get Chat Project Usage doesn't list that project, so I can't get its name. Any workaround?**

Try a wider date range. Get Chat Project Usage omits any project that had no chat activity between `starting_date` and `ending_date`, so a `claude_proj_` ID from a Usage and Cost Analytics API report (beta, header `analytics-usage-cost-2026-08-24`) can be missing from its results.

When the project did have chat activity outside the dates you first sent, extending the range can bring back its name. The earliest possible start is January 1, 2026. In Java and PHP the parameters are `startingDate` and `endingDate`, and in C# and Go they are `StartingDate` and `EndingDate`.